# The two ways to run Claude Code plugin commands

Claude Code has two entry points for working with plugins. Inside a session, you type `/plugin` or `/reload-plugins`. Outside a session, in a shell or a script, you run `claude plugin <subcommand>`, which installs and manages plugins without opening the `/plugin` panel. The plural spelling `claude plugins` is an alias and does the same thing.

The set of subcommands depends on the installed version, so the shell offers two levels of help:

```bash
claude plugin --help            # subcommands this version has
claude plugin install --help    # every option of one subcommand
```

Three conventions are shared across the shell subcommands.

**Exit codes.** Success returns `0` and failure returns `1`. Two subcommands extend this: `validate` returns `2` when it hits an unexpected error, and `eval` has additional codes of its own.

**Plugin arguments.** Wherever a subcommand expects `<plugin>`, it accepts either a bare `name` or the qualified form `name@marketplace`, where the marketplace is the source that offers the plugin. If two marketplaces offer a plugin under the same name, write the qualified form. For `configure` and `restore-set-aside`, the qualified form is the only one accepted.

**Scopes.** The `--scope` flag selects the settings file that the command writes to. Its values are `user`, `project`, and `local`. The `update` subcommand accepts a fourth value, `managed`.

A single command can show the last two conventions together:

```bash
claude plugin install formatter@my-marketplace --scope project
```

Here `formatter@my-marketplace` names the plugin unambiguously, and `project` picks the project's settings file as the destination.